**Q: For Zoom Contact Center, it looks like address book contacts are nested under their address book, so I need the book's ID even to update one person. Have I got that right?**

A: Yes. In the Zoom Contact Center API, as inventoried by the Zoom plugin for Claude, the paths for listing, creating, reading, updating and deleting address book contacts all include `{addressBookId}`. GET on the `contacts` path lists contacts (`listContacts`) and POST creates one (`createContact`). Adding `{contactId}` targets a single contact, which you read with GET, update with PATCH or delete with DELETE. Note that the delete operation's ID is `contactDelete`.

```
GET    /contact_center/address_books/{addressBookId}/contacts              listContacts
POST   /contact_center/address_books/{addressBookId}/contacts              createContact
GET    /contact_center/address_books/{addressBookId}/contacts/{contactId}  getContact
PATCH  /contact_center/address_books/{addressBookId}/contacts/{contactId}  updateContact
DELETE /contact_center/address_books/{addressBookId}/contacts/{contactId}  contactDelete
```